**Keeping the gap between Claude's call and its result empty**

Conversation history sent to the Claude API has one spot where nothing may be inserted: between the assistant message that requests tools (`tool_use` blocks) and the user message that answers them (`tool_result` blocks). For async tools, this holds for a call's first result, while later results go in later messages. When results are misformatted, the request can come back with an error such as "tool_use ids were found without tool_result blocks immediately after", which is the signal to recheck them.